Claap's listing in the Claude marketplace makes a claim about the reliability of its plugin's answers: they "come back sourced and consistent instead of re-derived on every run." The reason it gives is where the answers originate. They are read from Claap's structured fields, the AI fields into which customer signals are labelled, and are not inferred from raw recordings.